A consultant who advises medical device makers wants to know exactly which lookups Claude could run on Medicare coverage rules before she recommends a setup to her team. The CMS Coverage Connector, listed as "CMS Coverage" in the Claude marketplace, answers with a list of eight tools. The connector gives Claude access to Medicare Part B coverage policies from the CMS Coverage Database, including National Coverage Determinations (NCDs) and Local Coverage Determinations (LCDs). Its tools are named as follows:

```
get_contractors
get_ncd
sad_exclusion_list
search_articles
search_lcds
search_nca_cals
search_ncds
whats_new_national
```

Four of the names begin with `search_`: `search_articles`, `search_lcds`, `search_nca_cals` and `search_ncds`. Two begin with `get_`, namely `get_contractors` and `get_ncd`. The remaining pair, `sad_exclusion_list` and `whats_new_national`, completes the eight that she can write into her recommendation.